# The gap-surfacer skill in the Regulatory Counsel Plugin

Anthropic's claude-for-legal GitHub repository contains the regulatory-legal plugin, also called the Regulatory Counsel Plugin, which compares new regulations against an organization's policy library. A place where policy falls short of a requirement is a gap. The plugin's gap-surfacer skill starts from a one-line diagnosis: "Gaps get found and then forgotten." Its job is to take in gaps from the policy-diff skill, follow each one's remediation status until it closes, show what is open and aging, route items to owners, and notify those owners over Slack, with the user confirming every send.

Users never call gap-surfacer directly. Its frontmatter sets `user-invocable: false`, and it serves as a shared gap- and comment-tracker reference behind `/regulatory-legal:gaps` and `/regulatory-legal:comments`. The gaps and comments skills load it before they begin substantive work.

The record itself is a YAML file at `~/.claude/plugins/config/claude-for-legal/regulatory-legal/gap-tracker.yaml`. Each entry carries thirteen fields: `id`, `requirement`, `regulation`, `policy_affected`, `gap_type`, `owner`, `owner_slack`, `opened`, `due`, `status_verified`, `status`, `notified` and `resolution`. Two of them change at fixed moments. `notified` becomes true once the assignment notification has gone out, and `resolution` is filled in when the gap is closed.

Not everything in the tracker is a compliance gap. Entries whose `gap_type` is `watch` or `comment-decision` are tracking artifacts for pre-rule items, and the skill tells Claude to give them a separate bucket in the status report. The stated aim is that counsel reading at 7am can distinguish at a glance "fix this before a regulator notices" from "keep an eye on this."